Getting Claude Code and Claude Cowork onto agency computers relies on standard agency platforms for mobile device management (MDM), the tools used to administer an organization's devices. Anthropic named this deployment route in its July 7, 2026 announcement of the public beta, and the application delivered this way is Claude for Government Desktop.